`use_cache` is a parameter of the Claude API's web fetch tool that controls whether cached content may be returned. Its default is `true`. Setting it to `false` bypasses the cache and fetches fresh content. The parameter requires `web_fetch_20260309` or later, including `web_fetch_20260318`; Microsoft Foundry deployments hosted on Azure support only `web_fetch_20250910` and so lack it.

```json
{
  "tools": [
    {
      "type": "web_fetch_20260309",
      "name": "web_fetch",
      "use_cache": false
    }
  ]
}
```